More than 85,000 businesses, 80% of them repeat users: those were the adoption numbers Anthropic published on December 8, 2026. The businesses had arrived through organic discovery alone, according to Anthropic. The product they were using was QuickBooks in Claude, which lets businesses manage their books from within Claude.